# Decision guide: an Azure subscription that won’t link

Use these questions when a Microsoft Azure subscription fails to link in the Claude Platform Verification Portal.

**1. Did verification fail, or did it pass?**

If it failed and none of the causes that the portal lists fits, find out how Anthropic’s app received the Reader role. An assignment made in some other way, such as through the Azure portal, has to be deleted. A subscription owner then reruns the second of the two commands that the Verification Portal supplies.

If verification passed and only the link is missing, change nothing in Azure. Access was verified, so the setup stays as it is. Go on to question 2.

**2. Do your own customers use Claude through your product?**

If they do, stop here and don’t link again. Contact your account team. If they don’t, go on to question 3.

**3. Which message did the portal show?**

| Message | Your move | When to involve the account team |
| --- | --- | --- |
| “No Claude usage found in Microsoft Foundry for this subscription” | Confirm that you use Claude in this subscription. If it has no Claude model deployed, deploy one and link again. | When a Claude model is already deployed there |
| “Claude usage in this subscription is already linked somewhere else” | Link the subscription one more time. | When the same message comes back |
| “This subscription couldn’t be linked” | Have the subscription ID ready to send. | Right away, with that ID |